**marketing-claims-review is not a copywriter**

The marketing-claims-review skill, part of the product-legal plugin in Anthropic's claude-for-legal repository, states a limit on its own role: "It doesn't write the marketing." Its job is to fix what is wrong with copy that already exists. The rewrites it suggests keep the energy of the original, but ownership of the voice stays with the marketer.